A market-research agency's agents build spreadsheets and reports in their working directories. The agency is undoing an upgrade of self-hosted Claude Managed Agents, and the lead developer asks which sessions' files could vanish along the way.

The answer depends on how the team goes back:

- **Database restore:** the sessions at risk are those created since the backup.
- **Redeploy of 0.16.x or earlier:** every session that ran after the upgrade is at risk, regardless of when it was created.

A month-old session that ran again after the upgrade is thus at risk in such a redeploy, even though it predates last week's backup.

For each session at risk, the developer saves the `/workspace` files worth keeping to a `.tar` file, one archive per session. In a restore, this happens before the sandboxes start, since that step permanently deletes the `/workspace` files of sessions created since the backup.